**Q: In Cotality's MCP server, do a property's characteristics and its value come from the same tool?**

They are listed as two separate tools. Cotality's MCP server in the Claude marketplace includes `pd-get_property_characteristics` for property characteristics and `pv-get_property_value` for property value. The prefixes look alike, so it helps to note that `pd-` goes with characteristics and `pv-` goes with value. Each is the only tool under its prefix among the server's 21 listed tools. Property characteristics also appear in Cotality's example uses, where the company mentions looking up ownership and property characteristics for specific addresses from within Claude.